During early trials of an agent-driven rewrite, a reviewer at a software vendor keeps correcting the same kind of mistake by hand, one pull request after another. Anthropic's forward deployed engineers advise a different response in "How to prepare for AI-driven code modernization projects" (September 23, 2026): "You should modify the workflow, not each change, when issues surface." The workflow is the custom Claude Code dynamic workflow that generates the changes, and at this stage it is being refined on small parts of the codebase. The stated goal is confidence about the full run. Once scaled, changes should meet the certificate, the agreed conditions for a correct change, almost everywhere. Reviewers should also be comfortable merging under the promotion policy, the tiered review path agreed in advance that sets how much human review each change gets.